# Worked example: an allowlist for a view-only Managed Agents dashboard

A dashboard written in Python shows sessions and memory for Claude Managed Agents (beta), and it should never change anything. One way to enforce this is an allowlist of SDK paths under `client.beta`.

```python
ALLOWED = {
    "sessions.list", "sessions.retrieve",
    "sessions.events.list", "sessions.events.stream",
    "sessions.threads.list", "sessions.threads.retrieve",
    "sessions.threads.events.list", "sessions.threads.events.stream",
    "sessions.resources.list", "sessions.resources.retrieve",
    "memory_stores.memories.list", "memory_stores.memories.retrieve",
    "memory_stores.memory_versions.list",
    "memory_stores.memory_versions.retrieve",
}
```

Checking what was excluded confirms that the list is complete for these resources.

On the session itself, `create`, `update`, `delete` and `archive` stay out. A session has three nested resources, and each is reviewed in turn. From `sessions.events`, the list drops `send`, since `client.beta.sessions.events.send` is the call that delivers events to a session. From `sessions.threads`, it drops `archive`; threads have no `create`, `update` or `delete` to exclude. Both thread event methods are kept, as `list` and `stream` are all that `sessions.threads.events` has. From `sessions.resources`, the list drops `add`, `update` and `delete`.

For memories, `create`, `update` and `delete` are excluded. Memory versions cannot be created or updated directly, which leaves `redact` as the one method to keep off the list.

A denylist of the usual verbs (`create`, `update`, `delete`, `archive`) would have missed `send`, `add` and `redact`. It would also have let through `pause`, `unpause` and `run`, the lifecycle methods that `client.beta.deployments` has alongside `create`, `update` and `archive` and that no other resource offers.